**`libxcb-image.so.0` and `libxcb-keysyms.so.1` not found**

`libxcb-image.so.0` and `libxcb-keysyms.so.1` are XCB libraries that the Zoom Meeting SDK on Linux may report as not found. The Zoom plugin's Linux reference treats this as missing XCB libraries and gives one install command per distribution. Ubuntu uses the packages `libxcb-image0` and `libxcb-keysyms1`, while CentOS uses `xcb-util-image` and `xcb-util-keysyms`.

```bash
# Ubuntu
apt-get install libxcb-image0 libxcb-keysyms1

# CentOS
yum install xcb-util-image xcb-util-keysyms
```